In a sales demo app with a built-in video call, odd things happen without a pattern. Sometimes one action triggers the app's code twice, and sometimes the code does not react at all. The developer cannot reproduce it consistently.

The Meeting SDK Web 5-Minute Preflight Runbook in the Zoom plugin for Claude covers this in its fast decision tree: "Random event behavior -> listeners attached multiple times or detached too early." Listeners are the handlers that an app registers to respond to SDK events.

The developer searches for both faults in the Zoom Meeting SDK Web code: places where the same listener is attached more than once, and places where one is removed while still needed. The runbook indicates the proper timing elsewhere. Event handlers are registered when the SDK is initialized, and listeners and subscriptions are removed during component or app teardown.